The iHatePosting plugin, a Claude marketplace skill for the iHatePosting CLI (command-line interface), covers four kinds of social media work according to its listing. It is used for scheduling posts, for managing integrations, for uploading media, and for tracking analytics. All four tasks are carried out through the iHatePosting CLI, which the skill is designed for.